A newly hired in-house privacy counsel has finished answering setup questions about her team and wants to know where the answers went and how to fix one that she got wrong.

In the privacy-legal plugin (Privacy Counsel Plugin) from Anthropic's claude-for-legal GitHub repository, the cold-start-interview skill fills in a template titled "Privacy & Data Protection Practice Profile" and writes it to this path:

```
~/.claude/plugins/config/claude-for-legal/privacy-legal/CLAUDE.md
```

It is stored there so that every other skill in the plugin reads from the same understanding of the team's practice. She has two ways to correct it. The profile's own first line says "Edit this file directly," so she can open the file and change the answer. She can also run the interview again and regenerate the profile:

```
/privacy-legal:cold-start-interview --redo
```